**Q: If our AI security server goes down, does Claude stop working for everyone or carry on?**

You decide that in the Inference hooks settings for your Claude Enterprise organization. Under **Failure handling**, **Mode** controls what happens while the server that returns allow or deny verdicts is unreachable, or when verdicts time out:

- **Block the request** fails closed. Inference stops when the server can't deliver a verdict.
- **Allow the request** fails open. The request goes on to the model without inspection.

The same dropdown menu lists a third option, **Shadow mode**. It is a rollout tool rather than a failure policy: your server returns verdicts, and a deny blocks nothing.